A finance analyst at a logistics company knows exactly which question he needs answered for Friday's review. The hard part is the preparation. The figures sit in several systems, the records are inconsistent, and most of his week goes to extracting and stitching them together.

Prophecy built its DataGPT plugin for Claude around that bottleneck. In Prophecy's account, business users already know where the numbers break, and what slows them down is pulling, cleaning and joining messy data across systems. Prophecy says DataGPT does that work end to end, starting from raw data and ending with finished analysis and reports. All of it happens without leaving the Claude conversation. By Prophecy's description, the analyst would state his question in Claude, and DataGPT would carry out the pulling, cleaning and joining and produce the report there.